A property-management app lets an agent draft maintenance work orders. After recovering from a lost connection, the backend sees that the session is resting and shows "Done" to the building manager, though the agent was partway through and waiting on the app.

In Claude Managed Agents, a session status of `idle` alone doesn't mean the turn is over. What decides it is the `stop_reason` on the latest idle event, of type `session.status_idle`. If `stop_reason.type` is `requires_action`, the client shouldn't treat the turn as finished. Any other value lets the client's stream loop exit.

In the TypeScript SDK, the check on an idle event looks like this:

```ts
if (event.type === 'session.status_idle' && event.stop_reason.type !== 'requires_action') break
```

The app should therefore base its "Done" label on the most recent idle event's stop reason, since earlier idle events describe earlier moments in the session.